An application security reviewer is reading through an online store's assistant code. Her question is narrow: when text reaches the model as material to read rather than as instructions, which piece of code cleans it up and marks it off?

In Anthropic's anthropics/commerce-agents repository, which holds a shopping agent and a merchant agent built on Claude, that job belongs to `fencing.py` in the `commerce_common` package. The module holds `Fence`, which sanitizes and fences text that the model reads as data. The same module is also responsible for chip hygiene.

Because `commerce_common` has one module per mechanism and both role packages, `shopping_agent` and `merchant_agent`, build on it, the reviewer has a single file to start from for both agents. She opens `fencing.py`, reads `Fence` first, and then reviews the chip hygiene code beside it.